A developer starting a session in Claude Managed Agents, a beta feature, can follow an agent's newest version, lock onto a particular version, or adjust settings for a single run. All three choices are made through one field, `agent`. Supplying the ID string selects the newest version. Locking a version requires an object whose `type` is `"agent"`, and per-session adjustments require an object whose `type` is `"agent_with_overrides"`. A session here means an instance of an agent running within an environment.